**Full troubleshooting output for an invoice parser that logs with pino**

An accounting tool extracts line items from invoices with Claude, and one customer's requests behave oddly. The developer wants every message from the Claude client in the tool's pino log, labeled so that it can be told apart from the rest.

With the Anthropic TypeScript SDK (`@anthropic-ai/sdk`), the setup is:

```typescript
import pino from "pino";

const logger = pino({ level: "debug" });

const client = new Anthropic({
  logger: logger.child({ name: "Anthropic" }),
  logLevel: "debug"
});
```

`"debug"` appears twice on purpose. `logLevel: "debug"` makes the SDK send all of its messages to pino. `level: "debug"` makes pino show them, because pino's default level, `"info"`, hides debug messages. Pino prints only the message text, so headers and bodies don't appear. The SDK's log messages are meant for debugging only, and their format can change between releases.